**I've always deleted stuff after the cache breakpoint to keep bills down. That's harmless since the cached part is intact, right?**

Not on Claude API models with preserved thinking, such as Claude Sonnet 5.5 or Claude Fable 5.1. Each `thinking` block's `signature` covers every message before it. Removing content after a cache breakpoint, snipping history and pruning old tool results all count as prefix surgery, which sits in Tier 4 ("Stop"), the most severe class of break. The reasoning after the edit is lost under `drop_block`, or the request fails under `error`. No workaround exists, so end the practice. One exception stands: if a secret, personal data or injected text is in the conversation, you should still remove it.